**Which family carries the limited availability label?**

Three of the models listed for Claude Models on Google Cloud (Anthropic managed) are marked limited availability: `claude-mythos-5-2`, `claude-mythos-5-1` and `claude-mythos-5`, the IDs for Claude Mythos 5.2, 5.1 and 5. Another family has matching version numbers and carries no such label. Its IDs are `claude-fable-5-2`, `claude-fable-5-1` and `claude-fable-5`, and they identify Claude Fable 5.2, Claude Fable 5.1 and Claude Fable 5.